**Caching a fixed system prompt together with a growing chat**

Many apps on the Messages API pair a system prompt that stays identical on every request with a conversation that lengthens each turn. The two parts can be handled separately under prompt caching. The conversation is left to automatic caching, where a top-level `cache_control` field makes the API mark the end of each request. The system prompt, provided it never changes, can additionally receive a `cache_control` marker of its own. That extra marker is optional.